creating-draft-payables is the component of the Wingspan plugin for Claude that creates draft payables in Wingspan. A payable here is a new payment obligation to a contractor. Nothing is paid when the component runs. It is meant for requests such as "log a payment", "pay [name] $500 for [work]" or "record these payments".